Getting an authenticated Zoom Windows Meeting SDK app into a meeting takes four steps in order. First comes `CreateMeetingService(&g_meetingService)`, whose return value is checked against `SDKERR_SUCCESS`. Next, `SetEvent` attaches a listener derived from `IMeetingServiceEvent`. Third, the join details go into a `JoinParam`. Last, `Join(joinParam)` is called and checked the same way:

```cpp
err = g_meetingService->Join(joinParam);
if (err != SDKERR_SUCCESS) {
    std::cerr << "ERROR: Join failed: " << err << std::endl;
    return false;
}
```

The service object is an `IMeetingService` from `meeting_service_interface.h`. The Zoom plugin's authentication guide in `anthropics/knowledge-work-plugins` wraps the sequence in `CreateAndJoinMeeting`.